Project and asset data in the Conviso Platform is reachable from an MCP (Model Context Protocol) client through tools named for each record type. On the project side they include `get_projects`, `get_project`, `get_project_types` and `get_project_statuses`; for assets there are `get_asset` and `get_assets`. Two URL tools, `create_project_url` and `create_issue_url`, sit in the same list. These tools are part of the Conviso MCP Server, as shown on its Claude marketplace page.